Apprentice electricians ask a training app quick questions, and each request sends the same lengthy course handbook ahead of the question. They watch a blank screen before the first word appears.

That blank stretch is time to first token (TTFT), and prompt caching on the Claude API shortens it. The developer places `cache_control` markers so that the handbook becomes a cached prefix, meaning the unchanging opening part of the prompt. A call that reads the cache skips reprocessing that prefix, so TTFT falls on every such call.

The saving grows with the amount of the prompt that is cached. A long handbook followed by a one-line question is a favorable case, and the gain can be large. The exact seconds depend on the model, traffic, time of day and network, so the developer times the app with and without caching.